Cache write tokens are the input tokens that Claude's prompt caching stores so that a later request can reuse the same prefix. Their price depends on the time to live (TTL) of the entry. A write with a 5-minute TTL is billed at 1.25 times the model's base input token price, and a write with a 1-hour TTL is billed at 2 times that price. On Claude Sonnet 5.6, where base input costs $2 per million tokens, 5-minute writes cost $2.50 per million and 1-hour writes cost $4 per million.